**Send file content** controls whether the whole file is added to file frames, the messages that the beta file checks of Claude Enterprise Inference hooks send to an AI security server. It has no bearing on Microsoft Purview label reads. Anthropic reads labels from the bytes of Word, Excel, PowerPoint and PDF files and reports the result with the switch on or off. At its default of off, a file frame contains none of the file's bytes or text. Prompt frames are separate: while **Check prompts and tool calls** is on, one can hold text extracted from a file that the server allowed.